**One of my Claude Managed Agents sessions is already running and needs another tool. Can I add it without editing the shared agent? Same question for attaching a vault.**

The answers differ. For tools, yes: `sessions.update()` changes `tools` or `mcp_servers` on one running session without touching the agent object, which is the persisted config that your sessions reference. That makes it the right call when a single run needs another tool or MCP server and the shared agent should stay as it is.

For vaults, no. In Managed Agents (beta), `vault_ids`, the field that attaches vaults to a session, can be set only when the session is created. Decide which vaults a session needs beforehand and pass `vault_ids` in `sessions.create()`, because `sessions.update()` cannot attach them later.